Technicians servicing elevators message a troubleshooting agent, step away to test a circuit, and return three or four minutes later. By then the Go worker has finished with their session. The developer wants it to stay for five minutes.

`EnvironmentWorker`, the SDK helper that serves self-hosted sessions in Claude Managed Agents (beta), has an option for this wait: `MaxIdle` in Go, `max_idle` in Python, and `maxIdleMs` in TypeScript. It sets how long the worker tolerates an idle session before finishing with it, and it defaults to 60 seconds. Time spent idle with a `requires_action` stop reason is not counted.

The values are written differently in each language:

| Goal | Python | TypeScript | Go |
| --- | --- | --- | --- |
| Five minutes | `300` | `300_000` | `anthropic.Ptr(5 * time.Minute)` |
| No limit | `None` | `0` | `new(time.Duration)` |

The developer sets `MaxIdle` to `anthropic.Ptr(5 * time.Minute)`.